A Deprecated Model Context Protocol (MCP) feature does not vanish on the day its minimum window ends. Someone has to decide to remove it, and that choice belongs to the Core Maintainers while they prepare a release. MCP already handles SDK tiers this way: under SEP-1730, moving up a tier depends on maintainers deciding, not on a clock running out. The feature removal procedure that follows that model is defined in SEP-2596, the Specification Feature Lifecycle and Deprecation Policy (created 2026-04-17).